**Renaming `[web_search: ...]` in the quoting example**

The two `[web_search: ...]` lines open the `<response>` part of Anthropic's system prompt example for quoting sources with Claude Fable 5.1. That `<example>` block also holds `<user>` and `<rationale>` tags. The lines read:

```text
[web_search: Harbor Bridge closure Riverton Ledger]
[web_search: Harbor Bridge closure Coast Dispatch]
```

Both should be changed to carry the name of the application's own tool before the example is used. With the real name in place, Claude Fable 5.1 reads the lines as templated tool output and not as literal text that it is supposed to write in a reply.